# Runbook: context keeps filling up in Claude Code

Use this checklist when a Claude Code session runs short of context or stops with a thrashing error.

**Step 1: measure.** Run the following command to see what is using space:

```text
/context
```

**Step 2: know what competes for the space.** The context window is everything Claude has in view during the session. It contains:

- conversation history
- file contents
- command outputs
- CLAUDE.md, your persistent project instructions
- auto memory, the learnings Claude saves automatically
- loaded skills
- system instructions

Filling up is normal as work goes on, and Claude Code compacts the conversation into a summary automatically.

**Step 3: weigh MCP servers correctly.** If you have connected external services through MCP servers, their full tool definitions are not loaded up front by default. Claude Code defers them and loads them on demand through tool search. Before Claude uses a particular tool, the context consumed is limited to tool names and server instructions.

**Step 4: recognize thrashing.** Sometimes one file or one tool output is so large that context refills right after every summary. Claude Code does not repeat the cycle indefinitely. After a few attempts it stops auto-compacting and shows an error.

| Observation | Meaning |
| - | - |
| Context grows during work | Expected behavior |
| MCP tool names take context before any tool is used | Default deferred loading |
| Auto-compaction halts with a thrashing error | A single oversized file or tool output refills context after each summary |